When several Claude Managed Agents sessions should be graded by the same criteria, the outcome rubric can be stored and referenced by ID instead of being sent inline. Outcomes are in beta. The Files API provides the storage, through `client.files.upload` in Python, where `client` is an `Anthropic()` instance and `Path` comes from `pathlib`:

```python
rubric = client.files.upload(file=Path("/tmp/rubric.md"))

event = {
    "type": "user.define_outcome",
    "description": "Build a DCF model for Costco in .xlsx",
    "rubric": {"type": "file", "file_id": rubric.id},
}
```